**The SDK threw on bad tool JSON and I have no ID to reply to**

*I thought malformed input from an `eager_input_streaming` tool always gets answered with an `is_error` result. My Python stream raised and there's nothing to reference.*

That reply only works when you hold the `tool_use` block. A `tool_result` needs a `tool_use_id`, and when the Claude SDK raises the parse error before the block completes, there is no such ID to answer. This happens with the Python stream and with either the Python or the TypeScript tool runner (beta).

Re-issue the request in that case, with a cap on the number of retries. The error `tool_result` carrying the raw text is for the other situation: validation failed while you have the block, in a manual loop after `finalMessage()` or `get_final_message()`, or in a raw SSE client.